**Code review: an inventory script for the Claude Files API**

The script under review is meant to print every file stored through the Claude Files API and then save a local copy of a report that the team uploaded earlier. It uses the Anthropic Python SDK (0.124.0 or later, where `client.files` needs no beta header).

```python
import anthropic

client = anthropic.Anthropic()

for f in client.files.list().data:
    print(f.id, f.filename, f.size_bytes)

copy = client.files.download("file_011CNha8iCJcU1wXNR6q4V8w")  # our uploaded report
copy.write_to_file("output.txt")
```

**Comment 1: the listing is incomplete.** File listings arrive in pages, and `.data` exposes the first page alone. Any file on a later page never gets printed. Drop the attribute and loop over the result itself, which lets the SDK fetch each further page automatically:

```python
for f in client.files.list():
    print(f"{f.id}: {f.filename} ({f.size_bytes} bytes)")
```

Keep `.data` only where the first page is really all that is wanted.

**Comment 2: this file can't be downloaded.** The two download lines are written correctly, but the target is wrong. Downloading is limited to files that the code execution tool or skills created. A report that the team uploaded falls outside that rule, so remove the step for this ID.

**Comment 3: look up one file directly.** If the purpose of the last step was to confirm what the ID refers to, a metadata call does that:

```python
file_info = client.files.retrieve_metadata("file_011CNha8iCJcU1wXNR6q4V8w")
print(f"Filename: {file_info.filename}")
print(f"MIME type: {file_info.mime_type}")
```

The returned object reports the name in `filename` and the content type in `mime_type`, with no need to scan the full list.